**A dry run with the wrong number of cases**

Suppose the approved plan for hill-climbing a Claude-powered app covers 120 eval cases and the dry run comes up with 96. Proceeding with a note of caution is not an option: a case-count mismatch halts the pass. The discrepancy is visible because the runner reports its case count, reps, model and estimated cost beforehand, for comparison with the plan. This `/claude-api hillclimb` gate is known as printing the resolved scope.